**Effort levels and Opus 4.7 in Claude Code 2.1.111**

Claude Code, Anthropic's agentic coding tool for the terminal, has an effort setting that tunes speed against intelligence. Release 2.1.111 extended that setting for Claude Opus 4.7 with a new level named `xhigh`, placed above `high` and below `max`. The level could be chosen in three ways: the `/effort` command, the `--effort` flag and the model picker. It was specific to Opus 4.7, and other models fall back to `high`.

The same release changed how the `/effort` command behaves on its own. Called without arguments, it opens an interactive slider. The arrow keys move between levels, and Enter confirms the choice.

```
/effort
```

Opus 4.7 was also the condition for a plan change in 2.1.111. Max subscribers gained access to auto mode when using that model. Alongside this, auto mode stopped requiring the `--enable-auto-mode` flag.

A further addition was `/ultrareview`, a command for comprehensive code review that runs in the cloud. Its method is parallel multi-agent analysis and critique. The command takes two forms:

```
/ultrareview
/ultrareview <PR#>
```

The first form reviews the current branch. The second fetches a specific GitHub pull request by number and reviews it.